**Can I ship the bash handler from Anthropic's orchestration mode example as is? It looks like a complete `bash_20250124` implementation.**

It is deliberately simplified. The contract for `bash_20250124`, the Anthropic-defined bash tool for the Claude API, describes a persistent session. For clarity, the example starts a fresh subshell for each call instead, so a directory change or an exported variable from one command is gone by the next.

A production agent should back the tool with a long-lived shell. That makes three things behave as documented: the working directory, the environment and the `restart` action. In the Python example, a restart request only returns the text "Shell restarted." The handler also has no sandbox, and commands get the permissions of the process that launched it.